Planning next quarter's maintenance, a developer at a freight-forwarding firm wants to rank the company's Claude add-ons by how often staff use them. He pulled the full catalog and sorted it by `updated_at` as a stand-in for popularity.

That catalog comes from the Plugins API, which manages a Claude Enterprise organization's plugins: inventory, versions, access, file downloads and marketplace checks. Usage reporting belongs elsewhere. Which plugins and skills members use, and how often, is reported by the Analytics APIs, so the ranking should draw its numbers from those.

Coverage differs between the two as well. The Plugins API does not inventory plugins that Anthropic publishes, while the Analytics APIs do report their usage. If the developer compares usage figures against `GET /v1/organizations/plugins`, an Anthropic-published plugin can show usage and have no matching inventory entry.